# How to send a design from Claude Desktop on 3P to Canva, Gamma, or Miro

Users of Claude Desktop on third-party (3P) can copy a design, such as a wireframe that Claude made with the Design feature, into another app. This requires Claude Desktop 20.10192.0 or later, and it works for designs only, not for slide decks.

1. Open the design and click **Export**.
2. Look under **Send to**. An app such as Canva, Gamma, or Miro appears there only if it is supported, its connector is set up for you, and you haven't turned that connector off.
3. Select the app and confirm.

**What happens after you confirm**

Claude Desktop hands the design to Claude as a file, either in the chat or task beside the design or in a new task. Claude reads that file and uses the connector's tools to build a copy in the app you chose. Because Claude does the work, the design's content travels to your organization's inference provider and then, by way of the connector, to the other app. Each connector call is subject to the tool permissions that your organization set for that connector.

**If the design is open beside a chat**

A chat that lacks advanced file analysis can't send the design beside it. Open the same design from **Artifacts** in the sidebar and send it from there.

**When sending is off for everyone**

Sending isn't possible if an administrator has set `artifactsConnectorsEnabled` to `false`. It is also unavailable to HIPAA-ready organizations, a rule that applies to organizations on the Enterprise Admin Console.